**Not enough seats for everyone migrating in our domain claim. What happens?**

It depends on where you bought your Claude Enterprise plan. Domain claiming moves personal Free, Pro, and Max accounts on your verified domain into the Enterprise workspace, and a seat shortage shows up in one of two places:

- **Purchased directly through Anthropic:** you see an error message in organization settings prompting you to buy more seats.
- **Purchased through the AWS Marketplace:** migrated users see a message asking them to contact their admin when they try to log in after the migration.

On an AWS Marketplace plan, then, the message is shown to the migrated users at login and directs them to you.